**`fine-grained-tool-streaming-2025-05-14` and `context-1m-2025-08-07`**

`fine-grained-tool-streaming-2025-05-14` gained client support in the Anthropic Python SDK with version 0.54.0, released on 2025-06-10. `context-1m-2025-08-07` was added to the SDK's betas in version 0.63.0, released on 2025-08-12. Each was the only feature of its release. In both cases the date at the end of the identifier is earlier than the date on which the Python SDK added it.